**Contractor here. `prefix_diff.py` shows that my client's Claude Opus 5.5 harness rewrites a pinned document every turn and re-renders a date in `system`. Is there a way to tell from the diff which of these are bugs and which are intended?**

No, ask your client. The script diffs consecutive request bodies in the parts that the Claude API's preserved-thinking check compares (the `system` prompt, the `tools` and the earlier messages) and names each difference. That tells you what changed and therefore why later `thinking` blocks stop matching. Whether an edit is deliberate is a question that only the owner of the harness can answer. Bring them the list of edits you found and have them mark the intentional ones before you remove anything.